An engineering manager is estimating a sprint. His team needs order status from a delivery partner, and he wants to know what each way of getting it will cost in work: having the partner push updates, or checking for them repeatedly.

Anthropic's article "How to integrate APIs seamlessly" (October 27, 2025) sets out the trade-off. Webhooks, where the partner pushes the update, provide immediate updates. They also require three pieces of work: webhook validation, idempotency handling (so that a repeated delivery has no extra effect), and retry logic for failed deliveries. Polling, where the team's code asks at intervals, offers simpler implementation, but it increases API calls and introduces latency.

For the estimate, choosing webhooks means adding those three tasks to the plan. Choosing polling means a simpler build, with more calls and later updates to accept.